**Which SDK release handles `pause_turn` in the tool runner?**

*Two of our services use the Claude API's Python tool runner with different pinned `anthropic` versions. One carries on after a paused turn and the other doesn't. What's the cutoff?*

The cutoff is version 1.1.0 of the `anthropic` Python package. From 1.1.0 onward, the beta runner created by `client.beta.messages.tool_runner(...)` resumes a `pause_turn` stop reason by itself. Earlier releases do not, so compare the two pins against that number.

A `pause_turn` stop reason appears when a server-side tool hits its iteration limit. If you mirror the runner's history while streaming, treat it as a turn that continues, alongside `tool_use`. A paused turn has no matching `tool_result` user turn, so append the value of `runner.generate_tool_call_response()` only when it is not `None`.